**Q: Request-signing keys: which Claude compliance events cover them?**

Three activity types in the Claude Compliance API's feed, which you read with `GET /v1/compliance/activities`:

- `platform_signing_key_created` is logged when a new request-signing key is registered for the organization.
- `platform_signing_key_rotated` is logged when an in-memory signing key is rotated.
- `platform_signing_key_deleted` is logged when a signing key is permanently deleted.

To find rotations, for example:

```http
GET /v1/compliance/activities?activity_types[]=platform_signing_key_rotated
```

Keep these apart from API key events such as `platform_api_key_created`, and from the rotation of a webhook endpoint's signing secret, which has its own type, `platform_webhook_endpoint_secret_updated`.